Limiting the damage from a leaked credential is the goal when debugging Anthropic TypeScript SDK code in a browser on your own machine, since a credential in page code can be copied and used for anything it allows. A key confined to one workspace free of production data has a narrower reach, and a key that expires soon is usable for less time. The credential that fits is a Developer API key with single-workspace scope and a short key expiration, set during creation.